Response times are missing from the eval report for a Claude-powered ski conditions bot, although the runner logs them under a key of the developer's own choosing. The cases themselves, logged under `id`, load without trouble. The `/claude-api hillclimb` workflow, which improves an app over repeated eval rounds, treats the two kinds of key in `results.jsonl` differently. The case identifier is accepted as `prompt_id`, `id` or `case_id`. Perf keys, the per-case performance measurements, are read by exact name, so they need spellings such as `latency_s`, `tool_calls` and `web_searches`:

```json
{ "id": "case_17", "rep": 0,
  "latency_s": 12.4,
  "tool_calls": 2, "web_searches": 1 }
```

The fix is to rename the timing key to `latency_s`. The `id` key can stay as it is.